**Q: I'm new to protocol writing. In Anthropic's clinical-trial-protocol skill, what's the difference between the "clinical problem" paragraph and the "evidence gap" paragraph? They sound alike to me.**

The first describes the present situation, and the second describes what nobody knows yet. Both belong to the Study Rationale (Section 2.1) in this skill from Anthropic's healthcare plugin.

The clinical problem paragraph covers the disease's epidemiology, prevalence and incidence, using the skill's Step 1 research. It then states the current standard of care and the limits of current treatments: efficacy gaps, safety issues and access problems.

The evidence gap paragraph says what is unknown or poorly understood about treating the condition. It names the specific question that this study answers and explains why that question has not been adequately studied before.